**How do I get our claude.ai managed settings onto a Claude Code CI job that currently uses a Console API key?**

There are two routes. The first is an OAuth token. Generate one:

```
claude setup-token
```

Authorize it for your Team or Enterprise organization, and put it in the job's environment as `CLAUDE_CODE_OAUTH_TOKEN`. Also take out any credential that outranks the token, `ANTHROPIC_API_KEY` for example. This route fails for jobs started with `--bare`, since bare mode ignores `CLAUDE_CODE_OAUTH_TOKEN`.

The second route is endpoint-managed settings, meaning configuration placed on the device itself: deploy a managed settings file to the machine that runs the job. A `--bare` job needs this one.